A developer who joined an e-commerce team last month sees Claude posting scheduled messages in the on-call channel. The colleague who arranged them is on leave, one post is no longer useful, and she does not know what else is scheduled.

These posts come from Claude Tag routines, the scheduled tasks Claude runs in a channel. She can ask in the channel, for example, "@Claude, which routines are set up here?" and Claude lists the channel's routines. She does not have to wait for the person who created them, because anyone in the channel can change or disable a routine by naming it. If the list shows a Monday on-call handoff and a dashboard check, she can tell Claude to disable the dashboard check or move the handoff to another time.